**Reference: the tools of the Sisense MCP connector**

Sisense MCP connects Claude to an organization's Sisense analytics. Its listing in the Claude marketplace names 24 tools, which are sorted here into three groups by name.

Six tools fall outside the widget and dashboard groups:

```
getDataSources
getDataSourceFields
getDataPreview
buildQuery
loadSkill
listPulses
```

Nine tools carry "Widget" or "Chart" in their names and concern individual widgets and charts:

```
createWidget
updateWidgetTitle
updateChartType
rebindWidgetQuery
updateWidgetSorting
updateChartTrendForecast
updateWidgetStyle
updateWidgetDataOptions
updateChartMeasureTypes
```

Another nine carry "Dashboard" in their names:

```
loadDashboard
createDashboard
addDashboardWidgets
removeDashboardWidgets
replaceDashboardWidgets
addDashboardFilters
addDashboardNarration
updateDashboardTitle
updateDashboardRowHeight
```

Several of these names begin with "create", "update", "remove" or "replace", which could suggest that they alter content stored in Sisense. The connector's stated rule is that it never creates, edits or deletes dashboards, widgets, models or data there. A dashboard built during a conversation is a draft in the chat and is never saved to Sisense.

Access follows one rule for every request. Sisense MCP acts as the Sisense user who is signed in, and that user's existing permissions and data security apply without change.